**`POST /api/0/organizations/{org}/releases/` in Sentry**

This call creates a Sentry release. Its body contains `version`, `projects` (a list of project slugs), `refs` (objects with `repository`, `commit` and `previousCommit`) and `dateReleased`. The related path `/api/0/organizations/{org}/releases/{version}/commits/` only supports GET, which lists a release's commits; it has no POST. The sentry-api skill in Anthropic's claude-tag-plugins repository says to attach commits through the `commits` / `refs` arrays on the release's create or update body.

```
{"version","projects":["slug"],"refs":[{"repository","commit","previousCommit"}],"dateReleased"}
```